**Q: New to this. How many people does a Claude Team plan cover before we're into extra seats?**

Five. A Claude Team plan includes five members by default, and anyone beyond those five occupies an additional seat. In an organization of seven, for example, two people are in additional seats. The number five matters in two situations. When you remove a member who occupied an additional seat, you receive a prorated credit for the current billing cycle. And after canceling the subscription, an organization with fewer than five current members can still add members, up to five, until the billing cycle ends.